### Waiting for a retry that never comes

*My Claude Managed Agents session sent `session.error` the first time it set up `web_fetch`, then went `idle`. The agent was created without complaint a while back. Should I just wait for it to retry?*

Waiting won't help, because the session does not retry. A web search or web fetch setting is validated at create time and again when the session first initializes the tool. If a setting that was accepted earlier is no longer valid, the session emits `session.error` and goes `idle`.

Recover in three steps. First, update the session's tools with the corrected setting. Second, make the same correction on the agent, so that new sessions get the fix. Third, send a new `user.message` to get the session working again.